**Q: Is it true that I can make slide decks and documents in Claude without paying?**

Yes. On October 8, 2026, Anthropic took Claude Docs, Slides, and Design out of beta and made them available on every Claude plan, including Free. These are the tools for making docs, decks, and designs inside a Claude conversation. In that announcement, Anthropic said that people had made more than 45 million docs, decks, and designs in Claude since the tools were introduced in every Claude conversation. It added that most of what it had shipped since then came from user feedback and made the tools easier to use every day, so it was removing the beta label.